The Contact Center App Runtime (Zoom Client) is the environment for a Contact Center app running inside the Zoom Client. According to the Contact Center web reference in the Zoom plugin, a partner-built Claude plugin, such an app goes through five steps in order. It configures SDK capabilities, reads the running context, reads the engagement context and status, subscribes to events, and maintains engagement-scoped state, meaning state held per engagement.